Prompt length, on a Claude model whose price depends on it, includes tokens handled by prompt caching. Cache reads (tokens served from a stored prefix) count toward the request's prompt length, and so do cache writes (tokens being stored). Claude Haiku 5.5 is such a model, with separate rates for prompts up to 100,000 tokens and for prompts over 100,000 tokens, so its cached tokens help determine which set of rates a request pays.